**Briefing: scenario analysis in the 3-statement-model skill**

**Subject.** The 3-statement-model skill, in the model-builder plugin of Anthropic's anthropics/financial-services repository, instructs Claude on completing Income Statement, Balance Sheet and Cash Flow templates, including how to run three scenarios through one model.

**Mechanism.** A scenario toggle, built as a dropdown, sits in the Assumptions tab and works with CHOOSE or INDEX/MATCH formulas. A template may already have named its scenario selector cell: the skill lists that cell among common named ranges, together with revenue growth rates, cost percentages and key outputs (Net Income, EBITDA, Total Debt, Cash). Claude is told to look through existing names under Formulas → Name Manager in Excel before any data entry, and to place inputs in cells that feed them.

**The three cases.** Base follows management guidance or consensus estimates. Upside assumes above-guidance growth and margin expansion. Downside assumes below-trend growth and margin compression.

**What varies.** The key drivers to sensitize are revenue growth, gross margin, SG&A % (selling, general and administrative expense), DSO/DIO/DPO (days sales, inventory and payables outstanding), CapEx % (capital expenditure), interest rate and tax rate.

**Audit checks.** The skill names four:

- The toggle switches all statements.
- The balance sheet balances in all scenarios.
- Cash ties out, meaning ending cash on the Cash Flow Statement equals cash on the Balance Sheet.
- The hierarchy Upside > Base > Downside holds for net income, EBITDA, free cash flow (FCF) and margins.